**Changing some of a project's tags while keeping the rest**

When one tag on a Claude project needs a new value, or needs to be removed, the other tags do not have to be sent again. The Claude API handles such changes as a merge with the project's current tags, and its reference states: "Values for keys you don't name are kept." The request is a `POST` to the project's tags path, with the project's ID in place of `{claude_project_id}`:

```
POST /v1/organizations/apps/projects/{claude_project_id}/tags
```

This beta endpoint, used both for setting and for removing tags, is called Update Project Tags.